A science museum's calendar holds a single entry, "renew Claude connection", for the link that lets exhibit planners ask Claude about the collection database. The developer who added it assumed that one connection means one deadline.

A Claude Enterprise MCP tunnel depends on three credentials: the tunnel stack's connect token, the server certificate, and the certificate authority (CA). Any one of them expiring is enough to make requests through the tunnel fail, even while the other two are valid. The single entry should become one reminder per credential.

What each reminder asks for depends on the certificate option chosen at install. The connect token gets replaced under every option. With a setup token or your own CA, check that server certificate renewal runs and replace the CA before it expires (more than 90 days early for your own CA). With your own server certificate, renew it and replace its CA yourself.